Estimating print times for a full batch of models can occupy a 3D-printing service's slicing tool for many minutes. The developer exposed it as one call with no time limit, and Claude's scripts keep failing on big orders.

Those scripts come from programmatic tool calling, which lets Claude's code call your tools inside a code execution container (`code_execution_20260120` or later). A pending call waits about 4 minutes for its `tool_result` and then raises a `TimeoutError` in the running code. Two precautions are recommended:

* Implement timeouts in your own tool execution, so the slicer gives up and reports back instead of hanging.
* Consider breaking long operations into smaller chunks.

For this service, a tool that estimates one model per call is the smaller chunk. Claude's code can loop over the order and print a single total.